Customers of a 3D-printing shop describe jobs in free text, and the shop's Rust quoting service needs the material as a clean field. Its developer has a prompt and a schema but no request that joins them.

In the Claude Rust SDK, `MessageCreateParams::builder()` assembles the request. `MessageParam::user(prompt)` makes the user message, and a `JsonOutputFormat` wraps the raw schema. Passing that format through `OutputConfig::new().format(format)` enables structured outputs, so the reply follows the schema. The chain sets the model, token limit, messages and output config, then ends with `.build()`.

```rust
let format = JsonOutputFormat::new(json!({
    "type": "object",
    "properties": { "material": { "type": "string" } },
    "required": ["material"],
    "additionalProperties": false,
}));

let prompt = "Extract the material: print this bracket in black nylon.";
let question = MessageParam::user(prompt);
let params = MessageCreateParams::builder()
    .model(Model::ClaudeOpus5_6)
    .max_tokens(1024)
    .messages([question])
    .output_config(OutputConfig::new().format(format))
    .build();
```

`Model::ClaudeOpus5_6` selects Claude Opus 5.6. The service sends the request with `client.messages().create(params).await?`.